**First time handling errors over raw HTTP. What does the body look like when `/v1/messages` refuses to bill a linked customer?**

A refusal in Claude Platform's linked billing (beta) takes this form on `/v1/messages`:

```json
{
  "type": "error",
  "error": {
    "type": "billing_error",
    "message": "...",
    "details": {
      "error_code": "linked_organization_spend_limit_reached"
    }
  }
}
```

The outer `type` is `"error"`. Inside `error` you get the error type, a message, and the specific code at `error.details.error_code`. Don't count on that code always being present: the linked billing `401` and `503` errors have none. Identify those two by HTTP status together with `error.type`.